Merchandisers at an online furniture store asked for a "Stop" button on the tool that drafts product descriptions, for moments when the agent is working through the wrong collection. The developer's quick fix wired the button to the call that removes the whole run.

Claude Managed Agents treats these as different operations. Deleting a session is `DELETE /v1/sessions/$SESSION_ID`. Interrupting a running session is done by sending it an event of type `user.interrupt`, posted to the same `/events` URL that receives user messages. In cURL, with the common headers including the beta header:

```bash
curl -X POST https://api.anthropic.com/v1/sessions/$SESSION_ID/events \
  -H "Content-Type: application/json" \
  -H "x-api-key: $ANTHROPIC_API_KEY" \
  -H "anthropic-version: 2026-10-21" \
  -H "anthropic-beta: managed-agents-2026-04-01" \
  -d '{"events": [{"type": "user.interrupt"}]}'
```

The event here has a single field, `type`, inside the `events` array. The developer points "Stop" at this request instead of the delete call.